**Smarter Drafter in Claude: where do my answers go, and what file do I get back?**

Your answers pass directly into Smarter Drafter's assembly engine, the part of Smarter Drafter that generates the document. The finished document is then returned in the same Claude conversation, in one of three formats: PDF, DOCX, or EML. This is how the Smarter Drafter MCP, listed as a plugin in the Claude marketplace, completes a draft. The answers in question are your replies to the questions Claude asks after it has found the right automation in your Smarter Drafter account and retrieved its fields.